**Reviewing a pull request that puts `cache_control` at the root of a Claude Messages API body, right beside `model` and `max_tokens`. Isn't that a bug? I thought it only worked on content blocks.**

That placement is valid. When `"cache_control"` is a top-level field of the request body, the API automatically places it on the last cacheable block, so nobody has to choose a block for prompt caching.

The form you know is the manual alternative. There you attach `cache_control` yourself to the last block of the stable prefix, which is the portion of the prompt that stays the same between requests:

```json
"system": [
  {"type": "text", "text": "<large shared prompt...>", "cache_control": {"type": "ephemeral"}}
]
```

To verify cache hits for the change under review, read `usage.cache_creation_input_tokens` and `usage.cache_read_input_tokens` in the response.